**Three suspects after a deploy**

After Friday's release, Aisha's travel-booking agent stopped reusing its cached prompts. Three teammates had merged changes that day, and nobody knows which one is responsible.

Cache diagnostics in the beta Messages API narrow it down. A request that supplies `diagnostics.previous_message_id`, which identifies an earlier request, can get back `diagnostics.cache_miss_reason`, explaining why the prompt cache couldn't fully reuse that request's prefix. Three of its variants point to configuration changes:

- `BetaCacheMissModelChanged` means that `model` or `speed` differs from the previous request's.
- `BetaCacheMissSystemChanged` means that `system` differs.
- `BetaCacheMissToolsChanged` means that `tools` differ, for example because tools were added, removed or reordered.

Aisha's response shows `BetaCacheMissToolsChanged`. Nobody added or removed a tool, but one merge began sorting the list differently, and reordering counts as a change. A change to `speed` alone would have appeared as `BetaCacheMissModelChanged`.